An open-source static-site helper has a settings file where contributors added a switch labeled "basic or advanced file editing." It toggles between two Anthropic tool types, on the theory that the later date has more features.

The switch models the wrong thing. Versions of the text editor tool on the Claude API are model-keyed, so the model named in the request determines which `type` to send:

- Claude 4 and later models use `text_editor_20250728`.
- Earlier models use `text_editor_20250124`.

The maintainer can delete the setting and derive the `type` from the user's chosen model when building the `tools` array. No header logic is involved, because neither version needs a beta header. The text editor is a client tool, so with either version Anthropic defines the schema and the helper itself carries out the file edits.